Tomasz runs infrastructure for a logistics company and keeps its Anthropic setup in Terraform. A colleague asks which organization the configuration belongs to, and Tomasz wants Terraform to look up the organization's identifier and name so that he doesn't copy them in by hand.

The Anthropic Terraform provider has a data source for this, `anthropic_organization`. A data source reads existing information, and this one exposes two read-only attributes, both of type String:

- `id` is the ID of the Organization.
- `name` is the name of the Organization.

Because both are read-only, Tomasz can refer to them in his configuration but cannot set them through the data source.

Running `terraform init` installs the provider from the Terraform Registry when the configuration uses its only official source address:

```hcl
source = "anthropics/anthropic"
```

The provider is public beta pre-release software, so breaking changes may require Tomasz to update his configuration.